`/cold-start-interview`, the setup skill of the litigation-legal plugin in anthropics/claude-for-legal, separates two states that an MCP connector (an integration with an outside system such as Box or Gmail) can be in. A connector listed in `.mcp.json` is *available*. A connector that is actually responding is *connected*. The skill's instruction to Claude is "Check what's actually connected, not what's configured," and its stated reason is that confusing the two destroys trust.